Custom skills, the skills you upload to Claude to teach it your own workflows, aren't visible to colleagues until you share them. Admins have partial visibility: they can see the names of the skills and their sharing status. On Enterprise plans the organization has further access, since it can also download the skills' files with an Enterprise Admin API key.